**I'm new to all this. I just want to mention @claude on an issue and have it respond. Is the Claude Code Base Action what I need?**

Probably not. For simply tagging @claude in issues and pull requests out of the box, the Base Action's README points you to the Claude Code action and GitHub app at anthropics/claude-code-action. The Claude Code Base Action (anthropics/claude-code-base-action) serves a different purpose. It is a GitHub Action that runs Claude Code inside your GitHub Actions workflows, and you can use it to build any custom workflow on top of Claude Code. Pick the Base Action when you want to design the workflow yourself and supply your own prompt. Pick anthropics/claude-code-action when @claude tagging is all you are after.